**A sign-in page that needs to check an agent on the computer**

An accountant opens her firm's login page in the browser built into Claude Desktop. The page has to check Okta Verify, a desktop agent running on her laptop, before it lets her in. She has been copying the address into another browser to finish signing in.

The feature that fits is the "Local network access" setting in Claude Desktop's built-in browser. Claude Desktop v4.4212.0 (2026-10-29) added it to the built-in browser's menu for two cases: sign-in pages that check a desktop agent such as Okta Verify, and sites that talk to devices on the network. The setting is per site, and the browser asks a question the first time a site tries. The accountant answers that question when the login page first tries, and afterwards she finds the site's setting in the built-in browser's menu.